**Q: Our app has one component that cares about tool changes and another that cares about resource updates. I figured an MCP client gets only one subscription, so do I have to merge them?**

Merging isn't required. A client MAY hold several active subscriptions at the same time under the Model Context Protocol (MCP) specification version 2026-07-28, so one can listen for tools-list changes while another listens for resource updates. Each subscription is identified by the JSON-RPC request ID of its own `subscriptions/listen` request. Every notification repeats that ID in `_meta` under `io.modelcontextprotocol/subscriptionId`, which lets your client demultiplex the messages, meaning route each one to the subscription and component it belongs to.